The owner of a bicycle repair shop has written a long, unbroken explanation of how to adjust brakes. He would like a search engine to pull out part of his page as the highlighted answer, and he wonders whether the layout of the text matters.

According to the `content-creation` skill in Anthropic's marketing plugin (knowledge-work-plugins repository on GitHub), content should be structured for featured snippets, the name for those highlighted search answers. The skill names three formats for the purpose: definition paragraphs, numbered lists and tables.

Each format suits a different part of his page. He could open with a paragraph that defines the brake type, turn the adjustment procedure into a numbered list of steps, and put a comparison of parts into a table. The skill lists this advice among its SEO fundamentals, next to covering a topic comprehensively and answering related questions.